The MCP tunnel proxy is the component of an MCP tunnel on Claude Platform (research preview) that connects to your upstream MCP servers. As a defense against SSRF (server-side request forgery), it limits the destinations it will dial. With the default configuration, those destinations are the RFC1918 private ranges: `10.0.0.0/8`, `172.16.0.0/12` and `192.168.0.0/16`. The connection it opens to an upstream server works over IPv4 only.